The founder of a fast-growing startup has three sales reps and more prospects than they can handle. He wonders whether tools that put AI agents into sales are meant only for very large companies, and what his reps would do if agents took on part of the work.

Spara, a plugin in the Claude Marketplace, addresses both questions in its listing. It describes itself as "the platform for agent-led growth" and says it serves GTM (go-to-market) teams ranging from high-growth startups to the Fortune 500, so a company like his falls within the stated range. According to Spara, these teams win more revenue by putting AI agents to work across the full sales cycle, while their reps stay focused on the deals that need them. The revenue statement is Spara's own claim.